Pixel coordinates from Claude refer to positions in the image Claude saw, and images over a model's limits are scaled down automatically before Claude sees them. A zoom tool that crops by those coordinates needs them to match the developer's copy of the image 1:1. The Claude Cookbook's Python notebook gets this match by resizing the image in advance with `resized_size()`, the reference implementation published in Anthropic's public docs.